Anyone still calling the beta files or skills namespaces through the Anthropic CLI (`ant`) has worked with the generally available shapes since 2026-08-27, when release 1.28.0 moved those namespaces over and removed their dated beta header pins. The change followed release 1.25.0 of 2026-08-19, which announced general availability for the Files and Skills APIs and introduced toolsets for computer use and browser use.